**When the answer is only in a PDF's chart**

Suppose an annual report shows quarterly revenue only in a bar chart, and a user asks which quarter was highest. Claude can answer from the PDF as it is, with no separate step to extract the chart. The reason lies in how the Claude API handles PDFs: along with each page's text as a string, it supplies Claude with an image of that page, so diagrams and charts are available too.